**Quoting the record: the verbatim rule in the litigation-legal plugin**

Two record-fidelity rules govern every citation and quotation in advocacy drafting done with the litigation-legal plugin of Anthropic's claude-for-legal repository, one on verbatim quotes and one on pinpoint cites. Their canonical statement is in the shared guardrails of the plugin's `CLAUDE.md`. The plugin's brief-section-drafter skill repeats them, giving as its reason that it is the most common place the rule gets tested.

The verbatim rule covers words attributed to opposing counsel, a witness, the court or any record document. The skill tells Claude never to place such words inside quotation marks unless the exact passage is in front of it and can be cited. The source has to be open first, so work done from memory or from a summary uses no quotation marks. The skill argues that a nearly accurate quote is worse than a paraphrase on three grounds: it misrepresents the record, it is sanctionable if filed, and it will be caught.

For cases where the wording can't be located, the skill supplies markers. A clearly attributed paraphrase can carry the tag `[verify against record — Tr. p. __]`, and a missing quotation can be held open with `[verify exact quote — record cite pending]`. Its instruction is "Never fill the gap", since inventing even a single word of a quote is fabrication. The reviewer note must call out each `[verify exact quote]` that appears.

These markers fit the skill's general workflow. It has Claude load the case theory and house style from `~/.claude/plugins/config/claude-for-legal/litigation-legal/CLAUDE.md`, write in the house format, tone and citation style while staying consistent with the theory, and deliver a draft section with every unverified fact or cite flagged.